# Four mistaken beliefs about the Security posture response

These claims about the Compliance API endpoint `GET /v1/compliance/organizations/{organization_id}/security_posture` sound plausible and are wrong.

**"There is a score field somewhere."** The response has no score and no counts, and the endpoint has no summary subresource. To mirror the Security posture page's summary line, take entries rated `passed` as the passed figure. For the total, add up `passed`, `failed` and `not_attested` entries, skipping any whose `status` is `attestation_not_enabled`. Ignore `descriptive` entries for both figures.

**"`section` equals the page's product grouping."** It is the sole grouping field, but the page builds its product groups from more than sections. Totals per `section` give other rows, and nothing in the response recovers the page's groups.

**"A `null` comment means nobody wrote one."** An attestation is a person's recorded statement about a control, and it can have a comment. This endpoint returns none, even when the page shows one. Each `comment` is `null`, and `comments_status` is `not_enabled` or `not_permitted`.

**"Retrying will eventually produce comments."** The schema defines five `comments_status` values, and only one suggests that another request might help:

- `unavailable`: comments could not be read this time. A later request might succeed, though some causes persist until the customer acts.
- `requires_organization_key`: the key was not created in the organization, as with a parent-organization key. Retrying changes nothing.
- `not_permitted`: the key has neither `read:compliance_user_data` nor `read:org_audit`, which also makes every `attested_by` `null`.
- `not_enabled`: the endpoint does not return comments for this organization.
- `available`: comments were read, so `null` means there is none or it was saved moments ago.

The list can grow. Treat an unrecognized value as `unavailable`.